**A lobby kiosk that may look but not edit**

A hotel's lobby kiosk should answer guests using two lookups from the property's remote tool server, which also offers many staff-only actions. The developer wants one whole request body to copy.

The MCP connector (beta, Messages API) calls tools on a remote Model Context Protocol server directly. This current-format body for `claude-opus-5-6` enables only `tool1` and `tool2`, which stand in for the two lookups:

```json
{
  "model": "claude-opus-5-6",
  "max_tokens": 1000,
  "messages": [
    // ...
  ],
  "mcp_servers": [
    {
      "type": "url",
      "url": "https://mcp.example.com/sse",
      "name": "example-mcp",
      "authorization_token": "YOUR_TOKEN"
    }
  ],
  "tools": [
    {
      "type": "mcp_toolset",
      "mcp_server_name": "example-mcp",
      "default_config": {"enabled": false},
      "configs": {
        "tool1": {"enabled": true},
        "tool2": {"enabled": true}
      }
    }
  ]
}
```

`mcp_servers` says how to connect. The `mcp_toolset` turns every tool off through `default_config`, then switches two on in `configs`. The request also needs a beta header such as `mcp-client-2025-11-20`.